A user who closes several invoices or bills in one TRES session does not have the ERP connection checked each time. That check happens once, and three values of the chosen ERP are cached for later use: `id`, `integratedApp` and `companyName`. Each successful match ends with the question "Match another?", and the flow resumes at Step 2, identifying what the user has. This looping design is a ground rule of tres-invoice-bill-matching, a skill in the TRES Finance plugin for Claude Code.